**Which strings trigger "is not a recognized model id", by provider**

Claude Code's "is not a recognized model id" error has a narrow trigger when the switch comes through the Agent SDK or an app. On the Anthropic API, only a string that can't be a model ID gets it, for example a display name or an empty string. On any other provider, or behind a gateway or a custom `ANTHROPIC_BASE_URL`, only an empty string does. On every provider, Claude Code can still write its unrecognized-model diagnostic line at request time.